Each branch of a gym franchise gets its own eight-week class program from an agent, one session per branch. The same long list of standards is pasted into every request, and the developer would like to store it once.

Claude Managed Agents (beta) allows that for outcomes, which are graded tasks defined by a `user.define_outcome` event. The standards are the outcome's rubric, Markdown criteria that a separate grader scores. Uploading it once with `client.files.upload(...)` in the Python SDK makes it reusable across sessions. Each session then points to the uploaded file, here called `rubric`, by its ID:

```python
client.beta.sessions.events.send(
    session_id=session.id,
    events=[{
        "type": "user.define_outcome",
        "description": "Write the eight-week class program for the Riverside branch",
        "rubric": {"type": "file", "file_id": rubric.id},
    }],
)
```

The `description` changes per branch while the `file_id` stays the same.